**Q: A prompt is a prompt, right? I wasn't going to revisit mine just because we're adopting Claude Fable 5.2.**

It's worth a review. Claude Fable 5.2 (`claude-fable-5-2`) has behavioral differences and prompting patterns that are specific to it, and Anthropic documents them in a dedicated guide titled "Prompting Claude Fable 5.2". Read that guide with your existing prompts open beside it and compare them against the patterns it describes. The model is built for demanding reasoning and long-horizon agentic work, such as agent sessions that run for hours and multistep deep research. For what changes when moving from Claude Fable 5.1 or a Claude Opus model, there's also a separate migration guide.